**Q: Typical IP traps that /review-contract watches for?**

Four appear in the /review-contract skill of Anthropic's legal plugin as common intellectual property issues. One is a broad IP assignment that could capture the customer's pre-existing IP. Another is a work-for-hire provision that extends beyond the deliverables. The skill also names unrestricted feedback clauses (grants on suggestions or improvements) that give perpetual, irrevocable licenses. The last is a license whose scope is broader than the business relationship needs. These are the issues the skill lists for Claude's clause-by-clause analysis of a contract against the organization's playbook.